Old emails can linger in Claude after an admin corrects a Google Workspace attribute mapping or a person's primary email changes, since incremental syncing leaves existing records as they were. For a few people, removing them from the Claude app assignment and adding them back re-provisions their records. For everyone assigned, the admin briefly suspends provisioning in the app's Auto-provisioning settings and turns it on again. Logs should show no errors, and emails should match the SAML format, before people try again. Claude Enterprise plans and Console organizations using SCIM provisioning need this step, called a full re-sync.